**A food bank's weekly tidy-up job**

Every Friday, a food bank's agent lists the week's sessions, archives an unused agent and deletes test environments. It does this from a `limited` cloud sandbox on Claude Managed Agents (beta, header `managed-agents-2026-04-01`), with a key from the session's own organization. The volunteer developer wonders whether the sandbox restrictions break the job.

They don't. With the session's organization's key, the unaffected calls include requests that:

- Read or archive agents, sessions, environments or deployments.
- Delete sessions or environments.
- Read or delete session resources.
- Read, archive or delete vaults or vault credentials.

The key's owner is the condition: another organization's key gets 403 even on reads of agents or sessions, in stages from December 14, 2026. One warning applies to vaults. Never archive or delete a vault or credential from the sandbox in order to replace it, because creating the replacement can fail with any key.